**Q: Am I right that the Automations.app Clarity plugin treats click maps and area maps as different things? Our landing page has two buttons fighting for attention and people clicking on stuff that isn't a link.**

You are right. The Clarity Insights Skills - Automations.app plugin on the Claude marketplace has a skill named `clarity-element-area-disambiguation`, which interprets Microsoft Clarity's element-based click maps versus its area maps. The listing names four matters it examines through that comparison: tap-target hierarchy, nonlink clicks, overlapping components and competing CTAs (calls to action). Both of your problems are on that list. The two rival buttons are competing CTAs, and the clicks on things that are not links are nonlink clicks.